Letting the web fetch tool on Claude Platform reject unwanted file formats for you is not a dependable filter. Text, HTML and PDF are the supported types, but more types can be added with no announcement, and a format that fails now might not fail later. The rejection in question shows up in the tool result as `{"type": "web_fetch_tool_result_error", "error_code": "unsupported_content_type"}`. Read `unsupported_content_type` as a report about that one fetch rather than a blocking mechanism.